The Meltwater MCP server on the Claude marketplace lists ten tools, which fall into three groups by name prefix. One tool is `explore_plus_list_searches`. Six tools have names beginning with `listening_`, and the remaining three begin with `unified_retrieval_`. The server connects AI tools and workflows to Meltwater's media and social intelligence and requires an active Meltwater subscription.